# How to lay out and launch a minimal Claude Code mod

A small Claude Code mod needs one directory, two subdirectories and three files. These steps build one called `gallery`, written in JavaScript.

**1. Make the directories.** Create `gallery`, and inside it create `.claude-plugin` and `hooks`.

**2. Write the manifest.** The manifest describes the mod. Save it as `gallery/.claude-plugin/plugin.json`:

```json
{
  "name": "gallery",
  "version": "0.1.0",
  "description": "Opens a pane that draws one sample",
  "author": { "name": "Your Name" }
}
```

**3. Name the entry point.** The entry point is the module that holds the mod's code. List it in the `modules` array of `gallery/hooks/hooks.json`:

```json
{
  "modules": ["./register.js"]
}
```

**4. Add the code.** Save `gallery/hooks/register.js`. The module exports `register(on)` and uses `on` to attach handlers to events. This handler adds a `/gallery` slash command when the session starts:

```javascript
export function register(on) {
  on('session.start', async ($, e, next) => {
    await $.command.register({ name: 'gallery', description: 'Open the sample pane' })
    return next(e)
  })
}
```

What the command does when it runs is handled by further handlers in the same function, on events such as `command.run` and `ui.render`.

**5. Start Claude Code with the mod.** In your shell, change to the directory that holds `gallery` (its parent, not `gallery` itself) and run:

```bash
claude --plugin-dir ./gallery
```

For a mod with another directory name, put that name after `--plugin-dir`. Once the mod's handlers are in place, run its command, here `/gallery`, at the Claude Code prompt.